**Troubleshooting: the p99 for my Claude requests is hard to trust**

*Symptom.* You timed forty tasks against the Claude API, computed a p99, and want to know whether a change improved it.

*What the numbers mean.* Percentiles rank requests by how long they took. The p50 is the typical, middle request, with half of the requests faster and half slower. The p90 concerns the slowest 1 in 10. The p99 concerns the slowest 1 in 100.

*Cause.* Forty tasks is fewer than the hundred in which a single 1-in-100 request would be expected. A reliable p99 needs many tasks, and one derived from a few dozen is only a hint. If you choose p99 in the `/claude-api latency-optimize` workflow, it uses your choice and tells you about this limitation plainly.

*First check: do you need the tail at all?* The default focus for Claude latency work is the median with no numeric target. That default changes when slow outliers, a deadline or a target are the actual concern. If none of those applies, p50 is the figure to optimize.

*When a high percentile is right.* A machine caller with a deadline, such as a service that abandons the call after a fixed time, is the case where it usually matters. Measure the whole call at a high percentile and hold the result against the deadline. If that percentile is p99, plan on many more tasks than forty.

*A different case.* A job with a finish time is usually judged another way, by the wall-clock time of the whole job at production's concurrency.